**I set a plugin to "Installed by default" in our organization's Claude marketplace, assuming that locks it in. Someone turned it off anyway. How?**

"Installed by default" doesn't lock anything. In a plugin marketplace created by a Team or Enterprise owner, that option adds the plugin automatically for everyone in the organization, but members are free to turn it off. The option you want is "Required." A required plugin is also installed automatically for all members, with the difference that they can't turn it off or remove it. Choose "Installed by default" when members should keep the choice and "Required" when they shouldn't.